**Case study: a support team packages its first Claude Enterprise plugin**

A customer support team wants Claude to work the way its senior staff do. The team lead lists six needs, and an engineer maps each one to a plugin component.

1. The escalation guidelines and their reference files should be picked up whenever a task calls for them. That is a **skill**.
2. Staff retype the same handover prompt every shift. Saved as a **command** named `handover`, it runs when a member types `/handover`.
3. Drafting a refund summary should go to a helper that follows separate instructions. An **agent** is an assistant to which Claude can pass part of a task.
4. A check has to run by itself before Claude uses a tool. A **hook** fires automatically on a session event like this one.
5. Claude needs the tools and data of the ticketing system. An **MCP server** provides that Model Context Protocol connection.
6. The team has an in-house log search program that runs from the command line. A **CLI** component lets Claude run it.

The engineer uploads the package with `POST /v1/organizations/plugins`, using an Enterprise Admin API key with the `write:plugins` scope, and names no marketplace. The plugin therefore lands in the library marketplace, the organization-owned marketplace with source `manual` that receives such uploads. Nothing had been uploaded to it before, so this request creates it.

Content scanning is on in this organization, which affects the timing of later releases. On an unpinned organization-owned plugin, a version uploaded through the Plugins API is normally served at once. Members can be without the plugin while that version is scanned, and also after a failed scan. A version that a member or administrator publishes into the plugin is handled differently: it is served and pinned when the publish goes through.